A marketing coordinator at a small software firm has been told that her team's content work can be handled from inside Claude, and she wants to know where to look and how the link to her team's tool is made. The answer is GrowthX, a plugin listed in the Claude plugin marketplace. Its page is at claude.com/marketplace/plugins/growthx, where it is described as "GrowthX for Claude". The listing says the plugin does its work through the GrowthX connector, so the connector is the route for each task it names, from writing articles to reading reports. To find it, she opens that marketplace address and looks for the name GrowthX.